**Telling Claude that an argument takes a user's file**

An accounting startup has users paste invoice text into the chat because their connector's tool only takes strings. Tomasz, the backend developer, wants the tool to receive the actual PDF.

He needs a file argument, which is a tool argument that takes a user's file. It belongs to the experimental MCP extension `io.modelcontextprotocol/files`, so breaking changes are expected. To mark one, he adds `x-mcp-file` to the object schema of a top-level argument in the tool's `inputSchema`. For a PDF of up to 50 MiB, the marker on his `file` argument looks like this:

```json
"x-mcp-file": { "accept": ["application/pdf"], "maxSize": 52428800 }
```

It sits beside the file object's `type`, `description`, `properties`, and `required`, never at the root of `inputSchema`. He puts the argument on a new tool instead of the existing one. Claude sends files only to connectors added from the Connectors Directory, and the server must serve MCP revision 2026-07-28.